Stronger defenses against prompt injection (hidden malicious instructions meant to turn an AI agent against its user's wishes) were what Anthropic credited for its confidence in a wide release in August 2026. To have time to test the product and shore up those defenses, Anthropic had first announced it as a pilot one year earlier, in 2025. That pilot, and the later general release, was Claude in Chrome.